**Only the last step of the tool chain matters: which Claude API feature?**

Picture an agent that lists warehouses, checks stock in each one, and reports the single site with a part available. The per-warehouse responses are needed to reach that answer but have no value afterward, and placing them in context costs input tokens. Running the chain from code and handing Claude just the filtered outcome avoids this. The Claude API feature for it is programmatic tool calling, whose documentation cites both a higher score and a 24% input-token reduction on agentic search benchmarks.